One capacity dashboard for everything is the goal at a market-research firm. The firm codes interview answers with the Claude Messages API and runs longer investigations with Claude Managed Agents. After wiring the dashboard to the organization's limits, the developer finds nothing about the agents and files it as a bug in his parser.

The parser is fine. The Rate Limits API endpoint `/v1/organizations/rate_limits` returns the rate limits applied at the organization level for the Messages API and its supporting resources. Limits for other products, such as Claude Managed Agents, are not included in the response. The dashboard can use this endpoint, called with Admin API credentials, for the panel on interview coding. It shouldn't expect Managed Agents limits there or read their absence as a parsing error.